**Bedrock base URL** is a field on the **Connection** page of the Enterprise Admin Console, and other cloud providers have the same field. If it is filled in, Claude Code sends signed-in developers' model requests to that address. Whoever runs the address receives developers' prompts and what signs each request, so an admin should check the value before turning on sign-in from Claude Code.